**Walkthrough: what one `read` call can pull in (Claude Managed Agents beta, cloud environment)**

Suppose a customer sends a project archive, and the agent unpacks it into the sandbox's working directory. The agent then reads `app/billing/invoice.py`. More than that file's contents can reach it.

1. **The file's own directory.** A `CLAUDE.md` or `AGENTS.md` in `app/billing/` can load as instructions.
2. **Each parent.** The same file names in `app/`, and in the working directory itself, can load too. The climb stops at the working directory.
3. **References.** If one of those files contains `@docs/setup.md`, that file loads. It may reference another file, which may reference another, to a limit of five references deep.
4. **Paths outside the project.** A reference is not confined to the archive. It can name any location in the sandbox, as `@/etc/hosts` does.

Disabling `read` is the only setting that stops this loading.

A mounted GitHub repository adds a second route. An agent that has `read` loads the skills in the repository's `.claude/skills` directory as agent instructions, and no review step comes first.

**Why it matters.** Text that someone outside your team can write is *untrusted input*, and it can tell the agent to use a powerful tool that it holds, such as `bash`. A ticket or a webpage is an obvious case. The customer's archive is another, and its author also chooses what the `CLAUDE.md` files say and which paths they reference.

**What to do.**
- Mount only repositories you trust.
- Class any repository, package or archive that an outsider can write as untrusted input.
- Before such files enter the sandbox, check which tools and credentials the agent has.